Which block closes the part of the prompt that a warm-up call and later user calls have in common? Usually it is the system prompt or the tool definitions, and that is where a Claude pre-warm request (`max_tokens: 0`) needs its cached prefix to end. Leaving the choice to automatic caching through a top-level `cache_control` field selects the last block instead, which is the placeholder message. The Messages API feature that gives the needed control is the explicit cache breakpoint, set directly on the shared block.